Reading the logs of a data-cleaning agent, a developer sees long stretches of reasoning early in each job and much less near the end. The pattern began after he gave Claude Opus 5.6 a token allowance for the job, and he wonders whether something switched thinking off.

The pattern matches how two Claude features interact. Adaptive thinking lets Claude determine when and how much to use extended thinking. A task budget, set in `output_config.task_budget` on the Messages API (beta, header `task-budgets-2026-03-13`), is an advisory token total for the full agentic loop. Thinking tokens are included in its count, along with tool calls, tool results and output. Adaptive thinking on Claude Opus 5.6 therefore scales down as the budget depletes.

When choosing `total`, count thinking as part of the spend. The `usage.output_tokens` figure already includes thinking along with text and tool calls.